A blank revision on a routing does not mean that the routing is the latest one. When plant data is being consolidated and a part's routing carries no revision, the status given to it is "revision unknown", and Claude is not to presume that it is current. The rule appears among the edge cases of `data-consolidate`, the skill in Anthropic's Claude for Manufacturing plugin that joins exports and connector data.